**Q: How does `/chronology` deal with an event that falls right between two significance levels?**

It rounds down and asks for a lawyer's judgment. The chronology skill in Anthropic's claude-for-legal litigation-legal plugin uses three tags: 🔴 Key, 🟡 Relevant and ⚪ Background. For an entry that sits between 🔴 and 🟡, or between 🟡 and ⚪, Claude is instructed to apply the lower tag and add this marker inline:

```
[SME VERIFY — borderline significance call]
```

Counsel's judgment overrides the skill's call. The skill's stated reasoning is that a chronology that confidently over-tags is less useful than one that surfaces its uncertainty.